**A second app on domains the organization proved earlier**

Consider an organization that has proven `example.com` and `example.net` and now builds another Linked billing app in the Claude Platform OAuth beta. Its homepage is on `example.com`, its one non-local redirect URI is on `auth.example.net`. The two are on different domains, and that's acceptable here, because existing proofs cover the homepage and every non-local redirect URI. When the team publishes in the Claude Console, the **Prove your domain** step is skipped.